**Q: If my Claude Managed Agents session generates a report, how do I get it back out? And going the other way, how does my code get in?**

For getting things out, Claude Managed Agents supports listing and downloading session outputs. You list what the session produced, then download the report.

For getting things in, there are two routes. Files are handled through file upload, mount paths and session resources, where a mount path is the location at which a file is mounted. Code hosted on GitHub has a dedicated resource type, `github_repository`. It supports multi-repo mounting, so a task isn't limited to a single repository, and it supports token rotation for when the GitHub token changes.